WiX Stores Sales & CRO - Automations.app carries a disclosure in its Claude marketplace listing about what its output can promote. The wording is: "Results may recommend a free signup for Poptin’s own service or mention its paid plans." The statement says "may", so it describes a possibility, and it covers two things: a free signup for Poptin's service and references to Poptin's paid plans.